The head of operations at a design agency asks two questions: how has spending on Anthropic developed over time, and which colleagues account for it? Amara, the agency's only developer, maintains a Rust reporting job and has to answer both.

Two beta cost report resources in the Anthropic Rust SDK match those questions. Both sit under `client.beta().organization().analytics()`, and each offers nothing but a `list` method.

The trend question goes to `cost_report().list(CostReportListParams)`, which sends `GET /v1/organizations/analytics/cost_report` and, once awaited, gives `Page<BetaAnalyticsCostReportTimeBucket>`. The question about colleagues goes to `user_cost_report().list(UserCostReportListParams)`, which sends `GET /v1/organizations/analytics/user_cost_report` and gives `Page<BetaAnalyticsCostUsersItem>`.

```rust
// a: CostReportListParams, b: UserCostReportListParams
client.beta().organization().analytics().cost_report().list(a).await
client.beta().organization().analytics().user_cost_report().list(b).await
```